Voice STT, the speech-to-text support behind voice input in Claude Code, was extended to 10 new languages in version 2.1.69 (March 5, 2026). The additions were Russian, Polish, Turkish, Dutch, Ukrainian, Greek, Czech, Danish, Swedish and Norwegian. With these included, the number of languages supported at that release reached 20 in total.